**A 3-10× error in eval budgets**

Token counts guessed in advance routinely miss by a factor of 3-10×, and a price built on them inherits the miss. A developer who quotes the expense of evaluating a Claude application from assumed token counts can thus end up several times away from the real figure. One measured run is the minimum needed to put the number on solid ground. Quoting a figure without that measurement is the eval-building failure mode called guessing at cost.